A Claude Managed Agents session that has been archived, or whose status is `terminated`, can still be opened from a terminal for reading. What a developer cannot do there is act on it, so no message or interrupt can be sent from that view. This read-only behavior belongs to `ant beta:sessions connect` in Anthropic's `ant` CLI, which otherwise lets the attached user intervene in a session.